**Reaching $44.20 per share from three valuation methods**

A weighted-average price of $44.20 per share is the sum of three contributions: $21.00, $13.50 and $9.70. The first is a discounted cash flow value of $42.00 at a 50% weight, the second a trading comps value of $45.00 at 30%, and the third a precedent transactions value of $48.50 at 20%. These illustrative figures sit in one table that also lists every method's enterprise value and equity value. That reconciliation framework is called a valuation bridge in the valuation-methodologies reference of the initiating-coverage skill, in the equity-research plugin of Anthropic's anthropics/financial-services repository.